`/claude-api cost-optimize` is the cost-trimming command in the upkeep step (Step 5) of Anthropic's single-agent-loop-kit.

```
/claude-api cost-optimize
```

It profiles where the tokens go and proposes savings one change at a time. The kit sets a condition on timing: run it once the design has stopped moving. Tuning therefore comes first and cost trimming second, as the heading "Tune, then trim cost" indicates.